**"This organization already has the maximum number of tunnels it may create"**

That message, like **Limit of 10 tunnels reached**, means that a Claude Enterprise organization has hit its cap on MCP tunnels. Either remove a tunnel that you don't use, working with the person who runs its tunnel stack, or ask your Anthropic account team about the limit. Removal archives the tunnel, and archiving is permanent. If setup later returns a 400 for an archived tunnel, you have to set up a new tunnel.